Windsor Video is the connector included in Windsor.ai for YouTube & Video, a Claude marketplace plugin for YouTube channel analytics. It connects to `mcp.windsor.ai`. The plugin, which is made by Windsor.ai and is read-only, lists Windsor Video among its contents alongside components such as video-get-started, video-insights and video-analyst.